**File size cap for Claude's file creation?**

The cap is 30MB per file, and it applies in both directions: to files you upload and to files you download. This limit belongs to Claude's code execution and file creation feature, which lets Claude run code to build and work with spreadsheets, slides, documents and PDFs. It is a per-file number, and Claude can handle several files in one chat. Files that you send to connected apps, or save from them, have different limits, so don't assume 30MB applies there. PDFs larger than 30MB are a special case that Claude can process through its computing environment.